Dele maintains internal tools at a logistics firm. He has a small server that provides an outside integration, and he wants it to ship with his Claude Code plugin so that colleagues never have to launch it by hand.

A Claude Code plugin handles this through its MCP server definitions, which are written in JSON. According to the plugin-structure skill in Anthropic's plugin-dev plugin, a definition can live in a `.mcp.json` file at the plugin root or inline in the manifest, `plugin.json`.

The servers start automatically when the plugin is enabled, which settles Dele's concern about manual launching. They also integrate with Claude Code's tool system. Dele creates `.mcp.json` at the top level of his plugin directory, defines the server there, and tells his colleagues that enabling the plugin starts it.